**Q: Python SDK: how do I upload a PDF for Claude and get its ID?**

Call `client.files.upload`, the upload method of the Claude Files API, and read the ID from the returned object:

```python
uploaded = client.files.upload(
    file=("document.pdf", open("/path/to/document.pdf", "rb"), "application/pdf"),
)
file_id = uploaded.id
print(file_id)
```

The `file` argument is a tuple of three items. First comes the filename, `"document.pdf"`. Second is the file object, opened in binary mode with `"rb"`. Last is the MIME type, which is `"application/pdf"` for a PDF.

The ID lives in `uploaded.id`. That value is what you pass as `file_id` in later Messages requests, for example inside a `document` content block for a PDF.